No open stream is required just to look at the events of a Claude Managed Agents session. A TypeScript program can request them when it wants them, loop over what comes back, and print each event's type and ID. This polling pattern awaits one call in the SDK's beta namespace and then iterates over `events.data`, not over the returned object itself. The method is `client.beta.sessions.events.list`:

```typescript
const events = await client.beta.sessions.events.list(
  session.id,
);
for (const event of events.data) {
  console.log(`${event.type}: ${event.id}`);
}
```